A trained scANVI model yields three results in the scRNA-seq integration reference of the scvi-tools skill, part of Anthropic's bio-research plugin. `get_latent_representation()` gives the latent representation, stored as `X_scANVI`. `predict()` gives predicted cell type labels for unlabeled cells, and adding `soft=True` gives prediction probabilities.

```python
adata.obsm["X_scANVI"] = scanvi_model.get_latent_representation()

predictions = scanvi_model.predict()
adata.obs["predicted_cell_type"] = predictions

soft_predictions = scanvi_model.predict(soft=True)
```